Marisol runs a bakery and has just installed Anthropic's Small Business plugin, from the anthropics/knowledge-work-plugins GitHub repository. Before she sits down to set it up, she wants to know what she will be asked about her shop.

The plugin's `smb-onboard` skill has an onboarding checklist with seven interview questions for the owner:

1. Industry and business type
2. Team size, including the owner
3. Top three headaches
4. Tools already in use
5. Preferred check-in cadence: daily, weekly, or only when asked
6. Website and brand look
7. Output format

The first question is worded "What kind of business do you run? Give me the one-liner." The third asks about "the things that eat your time or keep you up at night." Marisol can think through her answers to those seven topics before she starts.